A team that wants to analyze a codebase can, according to Anthropic, do so with Claude via GitHub integration and get expert-level reasoning. For handing off development tasks, Anthropic points to computer use, and for reaching smarter engineering decisions faster it points to a shared workspace. Writing, testing and debugging complex software completes the list. Anthropic groups these four uses of Claude on claude.com/solutions/coding, its coding solutions page, under the heading "Scale coding impact, not overhead."